`BetaTelemetryDestinationStateEnabledParams` is the `state` value that starts deliveries to a Claude API telemetry destination again. A telemetry destination is an OTLP/HTTP endpoint that receives an organization's OpenTelemetry spans. The body for the beta Update a Telemetry Destination endpoint looks like this:

```json
{"state": {"type": "enabled"}}
```

Enabling the destination doesn't reset its `delivery_health`.